The task virtual machine in Claude Desktop on third-party (3P), which runs the shell commands of tasks, uses different hosts and ports in earlier versions. Before Claude Desktop 19.9903.0, it reaches `archive.ubuntu.com`, `security.ubuntu.com`, and `ports.ubuntu.com` over HTTP, port 80, instead of HTTPS on port 443. Before Claude Desktop 19.28495.1, it also checks `deb.nodesource.com` over HTTPS, port 443, for the Node.js package list.